**Q: My Claude API tool loop already appends the response and resends whenever it sees `pause_turn`. Do I need a dedicated resume block as well, or am I done?**

A separate block is unnecessary, since appending the paused response as an assistant message and sending the request again is the whole resume procedure. One thing may be missing: a cap. The `pause_turn` stop reason appears when the server-side loop for tools like code execution or web search reaches its iteration limit, and a resumed request can pause again. Limit the number of resumes to prevent an infinite loop. Five is a reasonable example value. If the turn is still paused after the last allowed resume, stop and raise an error.